**Limiting the damage of a leaked sandbox credential**

Anything placed in a sandbox is readable by an agent that can run arbitrary bash, so the claude-quickstarts Daytona demo hands the sandbox a credential of narrow scope. It receives the work item's per-session `secret` and nothing else. That secret contains a sessions token valid for a single session, which means a leak gives no way to claim work belonging to a different session. The credential kept back on the `daytona_webhook.py` host is the environment key.